**List organization users in cURL**

List organization users returns one organization's users from the Claude Compliance API. In the cURL call below, replace `{org_uuid}` with a `uuid` from List organizations, and use a Compliance Access Key with the `read:compliance_user_data` scope.

```bash
curl --fail-with-body -sS -G \
  "https://api.anthropic.com/v1/compliance/organizations/{org_uuid}/users" \
  -H "x-api-key: $ANTHROPIC_COMPLIANCE_ACCESS_KEY" \
  -H "anthropic-version: 2026-10-21" \
  --data-urlencode "limit=500"
```

Each record has `id`, `full_name`, `email`, `organization_role`, and `created_at`. The order is organization join date ascending.